A home-made checker at a comic-book marketplace expects every line of two role policies to name a purpose. Run against the roles for a customer's Amazon S3 bucket, it complains about the last statement in each.

That statement is `EncryptAndDecryptThroughS3`, from the Enterprise Frontier Safeguards (EFS) Terraform setup file on Claude Platform. It appears in the verify, transcripts and review policies:

```hcl
Sid       = "EncryptAndDecryptThroughS3"
Effect    = "Allow"
Action    = ["kms:GenerateDataKey", "kms:Decrypt"]
Resource  = aws_kms_key.retention.arn
Condition = { StringEquals = { "kms:ViaService" = local.s3_via_service } }
```

Its only condition is `kms:ViaService`, which ties use of the bucket's KMS key to S3. The S3 statements of the transcripts and review policies test `aws:SourceIdentity`, but this one does not, so the checker should expect `kms:ViaService` here. The published copy is for review only; the customer runs only the file from the **Connect storage** dialog box.